**Q: Beta flags always travel as headers, right? I'm wiring up a mid-chat effort change through Bedrock's InvokeModel and was about to add one.**

InvokeModel is an exception. On Amazon Bedrock (`bedrock-runtime`), per-message effort is enabled from the request body: the beta value goes in an `anthropic_beta` array instead of a header. The relevant fragment of the body looks like this:

```json
{
  "anthropic_beta": ["mid-conversation-output-config-2026-07-01"]
}
```

The effort change itself is an entry in `messages`, with empty `content` and the new level:

```json
{"role": "system", "content": [], "output_config": {"effort": "low"}}
```

Leave the request's top-level effort value unchanged so that the cached prefix still matches. On `bedrock-runtime` this beta covers Claude Fable 5.2, Claude Mythos 5.2, Claude Fable 5.1, Claude Opus 5.6, Claude Opus 5.5 and Claude Sonnet 5.6.